`claude_agent_sdk`, the Python package of the Claude Agent SDK, provides `ClaudeAgentOptions` for configuration, `query` for running a session and `ResultMessage` for recognizing the result. A configured session iterates with `async for` inside an async function that `asyncio.run(main())` starts:

```python
import asyncio

from claude_agent_sdk import ClaudeAgentOptions, ResultMessage, query

async def main():
    options = ClaudeAgentOptions(
        model="claude-sonnet-5",
        allowed_tools=["Read", "Glob", "Grep"],
        max_turns=8,
        cwd="/path/to/repo",
    )

    async for message in query(
        prompt="Summarize the open TODOs in this repo",
        options=options,
    ):
        if isinstance(message, ResultMessage) and not message.is_error:
            print(message.result)

asyncio.run(main())
```

With `cwd` pointed at a real project, the TODO summary prints when the result message arrives.